# How to Centralize API Calls and Errors in a TypeScript MCP Server

These steps come from the Node/TypeScript guide in the mcp-builder skill of the anthropics/skills repository. Use them only in projects that already depend on v1 of `@modelcontextprotocol/sdk`.

**Step 1: Write one request helper.** The guide says to extract common functionality into reusable functions. Its `makeApiRequest<T>` helper defaults to GET, also accepts POST, PUT and DELETE, returns `response.data`, and rethrows any error.

```typescript
async function makeApiRequest<T>(
  endpoint: string,
  method: "GET" | "POST" | "PUT" | "DELETE" = "GET",
  data?: any,
  params?: any
): Promise<T> {
  try {
    const response = await axios({
      method,
      url: `${API_BASE_URL}/${endpoint}`,
      data,
      params,
      timeout: 30000,
      headers: {
        "Content-Type": "application/json",
        "Accept": "application/json"
      }
    });
    return response.data;
  } catch (error) {
    throw error;
  }
}
```

**Step 2: Translate errors in one place.** Error messages should be clear and actionable. The `handleApiError` function checks for an `AxiosError` and switches on the HTTP status.

```typescript
function handleApiError(error: unknown): string {
  if (error instanceof AxiosError) {
    if (error.response) {
      switch (error.response.status) {
        case 404:
          return "Error: Resource not found. Please check the ID is correct.";
        case 403:
          return "Error: Permission denied. You don't have access to this resource.";
        case 429:
          return "Error: Rate limit exceeded. Please wait before making more requests.";
        default:
          return `Error: API request failed with status ${error.response.status}`;
      }
    } else if (error.code === "ECONNABORTED") {
      return "Error: Request timed out. Please try again.";
    }
  }
  return `Error: Unexpected error occurred: ${error instanceof Error ? error.message : String(error)}`;
}
```

An Axios error that has no response but carries the code `ECONNABORTED` is reported as a timeout. Anything else reaches the last line, which uses the error's `message` when it is an `Error` and its string form otherwise.

**Step 3: Connect the two.** In the guide's user-search tool, the handler calls `makeApiRequest` inside `try`, and its `catch` block returns `handleApiError(error)` as the text content.